A project manager is preparing for a new MES, but the system has not been installed yet. The mapping is drafted, and she asks whether the connection can be listed as ready so that her checklist shows progress.

In the Claude for Manufacturing plugin, the custom-connector skill answers with the rule "No real records, no registration." Step 10 tests a connector on real records. Where that step cannot run (no instance yet, access not granted, or a test), the status is **Untested: not registered**, stated both in the reply and on the credential record.

Registration is Step 11, and it waits until real records have been shown back and confirmed. When it happens, Claude states concretely what the connector reaches, what it cannot do, how it refreshes, and which skills it now unblocks. A general capability claim does not satisfy the step.